**Stopping a Claude-made widget from spending money in the background**

A home screen widget can keep incurring costs with the Claude app closed. Beyond the plan's limit, its answers, task runs, and safety checks, along with new widgets and edits, draw on usage credits when those are enabled, and auto-reload may purchase more if it was switched on. One fix is disabling usage credits. Another is deleting the widget from its page in the app, then removing its task under Scheduled should the task survive. This concerns custom widgets in Claude for Android, a beta feature for Pro, Max, and Ultra plans.